**No errors from the Claude API on our HIPAA-enabled org. Safe to send PHI?**

A successful response doesn't establish that. In a HIPAA-enabled organization, the Claude API can refuse ineligible features with a `400` error whose message reads like "The requested features are not available for HIPAA-configured organizations: code_execution." That error is not a dependable way to catch every feature outside your Business Associate Agreement (BAA), and a request that goes through isn't proof of coverage.

Confirm coverage before any protected health information (PHI) is sent. Start with the signed BAA, which is the official source of truth, then check the HIPAA Implementation Guide and the feature eligibility table. Review the PHI handling guidelines too, because some features restrict where PHI can appear.